Simultaneous parallel requests are a blind spot for Claude API prompt caching, which normally lets a request reuse a prefix that an earlier request stored. Send N requests with an identical prefix at the same instant and all N pay full price. Each one looks for an entry that the others are still in the middle of writing, and such an entry can be read only after the first response begins streaming. Correct `cache_control` placement does not change this result.